**Q: So I put a tunnel in front of my local merchant MCP server from commerce-agents, and now every request comes back 421. What's going on?**

The 421 comes from the server's DNS-rebinding check, and the thing to look at is the `Host` header your tunnel forwards. For development, the merchant-mcp-server in anthropics/commerce-agents should be reached through an HTTPS tunnel that does two things: it terminates on loopback, and it rewrites the `Host` header to `127.0.0.1:<port>`. Otherwise the check answers with HTTP 421. If you started the server at its documented address, `127.0.0.1:8201/mcp`, the rewritten header is `127.0.0.1:8201`. The loopback part matters because the server refuses other hosts unless `MERCHANT_MCP_UNSAFE_ALLOW_NO_AUTH=1` states that an authenticating gateway is in front of it.